**Questions developers ask late in a Claude cost search**

These questions come up when an eval is being used to lower what a Claude-powered app costs without giving up quality.

*My fifth prompt rewrite might be the good one. Is that likely?*

The expected pattern says otherwise. Gains from prompt editing arrive in rounds 1-2. An app's own eval is the final measure, but later rounds are not where the wins usually appear.

*After I lowered effort, one case failed. Is that case now broken?*

Not necessarily. Reducing Claude's effort setting does not condemn a fixed list of cases. Shallower thinking fails wherever the margin is thin, so the failures move: the case that failed in this run may pass in the next while a different one fails.

*How many model and effort combinations do I have to try?*

There is no quota. Each pairing of a model with an effort level is a cell, and stepping through cells is the model×effort walk. The walk ends by itself when two conditions hold together. First, no unprobed cell has a projected cost below that of the incumbent, the best configuration so far. Second, the extension trigger, the signal that would call for extending the walk, is quiet. At that point the incumbent is the answer.

*Can I run one more cell for peace of mind?*

Probing further "to be sure" is a mistake once the walk has stopped. A team that wants information from outside the walk has one sanctioned way to buy it: the declared quality-reference cell, a model and effort pairing designated as the reference point for quality.